A game studio's tools programmer has one shared HTTP client for everything that talks to Claude. The client is configured with an address that includes the workspace, and she now wants to reuse it for an internal admin panel that lists workspaces, shows spending and displays limits.

The studio runs on Claude Models on Google Cloud (Anthropic managed), the Claude API operated by Anthropic and accessed through a Google Cloud project. On this offering, a group of administrative calls uses the base URL without the workspace. The group consists of the workspace endpoints, the usage endpoints, the cost endpoints, the rate limit endpoints, the Activity Feed, and the Safety Cases API (beta).

Everything her panel needs falls in that group. She should give the panel its own client configuration, with the form of the base URL that leaves the workspace out.